Signature errors on Claude Workload Identity Federation (WIF) token exchanges after a Kubernetes cluster upgrade can mean that the service account signing key was rotated. Upgrades are typically the only time this uncommon rotation occurs. Exchanges keep failing until the new key set is pushed to the federation issuer, and it can be refetched with `kubectl get --raw /openid/v1/jwks`. The duty to push it falls on you when the issuer uses `inline` JWKS mode.